**Self-hosted sandboxes and MCP tunnels: what stays inside the enterprise**

Self-hosted sandboxes and MCP tunnels are two Claude Managed Agents features that Anthropic announced on May 19, 2026. Together they place two things within an enterprise's established boundaries: the sandbox where an agent executes tools, and the services that the agent reaches, such as private Model Context Protocol (MCP) servers. Both of these run under the security and runtime controls that the enterprise itself operates.